Writers using an interactive-fiction studio want to watch a side character's dialogue appear word by word while a helper agent drafts it. The developer currently re-fetches that helper's event list every second, and the text arrives in lumps.

Claude Managed Agents (beta, header `managed-agents-2026-04-01`) can preview the text as the model generates it. Every subagent in a multiagent session runs in its own thread, and each thread's stream accepts the same `event_deltas[]` parameter as the session-level stream. Open the helper's thread stream with the opt-in:

```
GET /v1/sessions/{sid}/threads/{tid}/stream?event_deltas%5B%5D=agent.message
```

Here `{sid}` is the session id, `{tid}` is the helper's thread id, and `%5B%5D` is the URL-encoded `[]`. One limit matters: only plain assistant text is previewed. The dialogue has to be written as an ordinary assistant message in the helper's thread, because a reply addressed to the coordinator is not previewed.